After a fitness coaching startup moved from running agent jobs directly to launching them through its own script, two tuned behaviors vanished. Sessions were dropped after a minute of quiet again, and tool calls went back to single file, although the old options were still on the command line.

This is expected in self-hosted Claude Managed Agents (beta). When `ant beta:worker poll` runs with `--on-work`, which calls your script for each claimed work item, it ignores `--max-idle` (the wait on an idle session, default `60s`) and `--max-concurrent-calls` (simultaneous tool calls per session, default `1`). Both flags go on the `ant beta:worker run` command that the script starts.

The poller needs only the script:

```bash
ant beta:worker poll --on-work ./launch.sh
```

The command that `launch.sh` starts carries the tuning:

```bash
ant beta:worker run --max-idle 300s --max-concurrent-calls 3
```